Programmatic tool calling on the Claude Platform executes complex multi-tool workflows in code and keeps intermediate results out of the context window. Tool search dynamically discovers tools from large libraries without loading all of their definitions into the context window. Tool use examples are sample tool calls placed directly in tool definitions to demonstrate usage patterns and reduce parameter errors. Anthropic made all three generally available on February 17, 2026.